`rendering/claude-artifact.md`, a file in Anthropic's `k12-lesson-plan-creation` skill (GitHub repository anthropics/k12-teacher-skills), requires Claude to draw math figures in black on white so that they photocopy. Grid cells are square and at least a quarter inch, which means a grid from −8 to 8 needs about 4 inches. A number line that students mark runs most of the page's width, and any figure students plot or mark on is drawn blank.